Denying the Claude for Office add-in access to files by MIP label GUID takes one statement in the per-user config returned by a bootstrap endpoint, the HTTPS handler that the add-in calls at startup. The statement names the resource type `open_file`, matches it with an identifier of type `mip_label_guid`, and denies the action `addin.access`. An actual label GUID goes where the placeholder `<guid>` stands.

```json
{ "effect": "deny", "action": "addin.access",
  "resource": { "type": "open_file",
    "identifiers": [{ "type": "mip_label_guid", "equals": "<guid>" }] } }
```

This object is one entry of the response's `access_policies` array.